**Finding the permission updates Claude Code proposes for a request**

When Claude Code is about to ask for permission to use a tool, it may pass a `PermissionRequest` hook its own proposals, for example a new allow rule or a different permission mode. The proposal below would add an allow rule for one Bash command, with `localSettings` as the destination. Such entries arrive in an input array that isn't always present, named `permission_suggestions`:

```json
{
  "permission_suggestions": [
    {
      "type": "addRules",
      "rules": [{ "toolName": "Bash", "ruleContent": "rm -rf node_modules" }],
      "behavior": "allow",
      "destination": "localSettings"
    }
  ]
}
```